An audit trail of Model Context Protocol (MCP) activity records which server acted, which tool was used and when. Administrators should keep one on managed machines where their tooling supports it. Its value shows during an incident review: the log lets reviewers reconstruct what a compromised or overreaching local MCP server actually did, where otherwise they would have to guess from the permissions that the server held.